**Q: Where are the test results showing how Claude Opus 5.5 did on safety? Is that a blog post or something?**

The document you want is called a system card. The one for Claude Opus 5.5 is published at https://www.anthropic.com/claude-opus-5-5-system-card, and it is where Anthropic reports the model's safety evaluations. It also covers the deployment decisions made for the model. Don't confuse it with the announcement at https://www.anthropic.com/claude-opus-5-5: the two addresses start the same way, but only the system card URL ends in `-system-card`. The card is specific to Claude Opus 5.5 (API model ID `claude-opus-5-5`), a legacy model released September 22, 2026. The current Opus model is Claude Opus 5.6.